To open one particular Claude Managed Agents agent in the platform.claude.com Console, put the workspace and the agent's id into a URL with an `agents` segment between them. Among the Console links that the launch-your-agent skill for Claude Code lists in its CMA API reference, this is the one marked as confirmed in use:

```
https://platform.claude.com/workspaces/<workspace>/agents/<AGENT_ID>
```

Claude is meant to paste it when an agent becomes ready for the founder to review.